**Which connectors Claude transfers files for**

An MCP server that depends on Claude transferring files can't rely on being added by URL, since custom connectors don't get this capability. Three conditions have to hold: the server is listed in Anthropic's directory as a directory connector, the listing satisfies the requirements set for the feature, and the feature is available where the connector is being used. When all three are met, the connector can use file transfers.